When the Research Desk runs its scheduled weekly memo, the agent needs to know which companies to watch and which identity to use for EDGAR access. Both values enter through template placeholders, `{watchlist}` and `{edgar_identity}`, in the memo's task prompt. That prompt lives at `research-desk/prompts/memo_task.md` in anthropics/cwc-workshops, Anthropic's GitHub repository, where the Research Desk is Claude Managed Agents workshop sample code for an equity research desk that reads SEC filings.